Gardeners donate packets to a neighborhood seed library with notes like "purple pole beans, saved 2023." A volunteer developer is wrapping the Claude call in a small Python helper and needs three names: what to call, where the record definition goes in, and where the filled record comes out.

With structured outputs, which make Claude's response follow a schema sent with the request, the Anthropic Python SDK supplies all three. The method is `client.messages.parse()`. The Pydantic model enters through the `output_format` argument. The extracted data leaves on the response's `parsed_output` attribute.

```python
import anthropic
from pydantic import BaseModel


class Packet(BaseModel):
    variety: str
    year_saved: str


client = anthropic.Anthropic()


def read_packet(note):
    response = client.messages.parse(
        model="claude-opus-5-6",
        max_tokens=4096,
        output_format=Packet,
        messages=[{"role": "user", "content": f"Extract seed data from: {note}"}],
    )
    return response.parsed_output
```

The helper returns `parsed_output`, so the rest of the library's code never has to pick the reply apart.